Leftover code in a children's geography game still reads `prefill + message.content[0].text`. It dates from Claude Opus 4.5, when each request ended with the `assistant` message `The answer is (` and the response held only the continuation. The game now runs on Claude Opus 5.6, sends no prefill, and asks for the letter in the system prompt.

Both halves of that line need to change. The reply no longer continues any prefilled text, so the letter must not be joined to the old string. The first block may not be the answer either: thinking is always on for Claude Opus 5.6, and in a Messages API response the `text` block can come after a `thinking` block. Select it by type in Python:

```python
letter = next(block.text for block in message.content if block.type == "text")
```

The game then checks `letter` against its options.